The ELA reference file, `references/ela.md`, belongs to the `k12-lesson-plan-creation` skill in Anthropic's `anthropics/k12-teacher-skills` GitHub repository and is loaded when the subject is English language arts. For grades 3–5, a band it calls "Transitional Comprehension," the file lays out a typical six-phase lesson arc: Launch → Close Reading → Discussion → Vocabulary → Writing Task → Exit Ticket. The arc is described as typical, and the skill is told to scale it to whatever the teacher requested.